SSH sessions run Claude Code on a remote machine from the Claude desktop app. After adding an SSH connection, you start a session from the **Code** tab in Claude Desktop and pick the remote machine. Claude then runs on that machine, which can be any one that you can log in to with `ssh`, such as a dev box or a cloud VM.